Default routing (`"fallbacks": "default"` in the Claude API's server-side fallback beta, `server-side-fallback-2026-07-01`) goes one level deep. If the model that it selects also declines, that second refusal is the response. The original refusal stands when its category has no recommended model or is excluded from server-side fallback. Models that you can't access are dropped with no error, and the refusal also stands if none remain for the category. On a model with no fallback models, the request runs on that model alone.